For querying PostHog analytics from a Claude conversation, two listed tools have names that begin with the word "query": `query-generate-hogql-from-question` and `query-run`. Both belong to the PostHog connector on the Claude marketplace, whose listing states that analytics can be queried using HogQL or natural language.